**New to this, so sorry if it's obvious. The Python examples for managing Claude's Workload Identity Federation build the client with empty parentheses. Where does the credential come from?**

It comes from the environment. For Workload Identity Federation (WIF) calls to the Admin API, the SDK and the `ant` CLI send the `org:admin` access token that they find in `ANTHROPIC_AUTH_TOKEN`. In an automated workload configured for federation, they perform the token exchange themselves. In both cases the Python client needs no arguments:

```python
client = anthropic.Anthropic()

service_accounts = client.organization.service_accounts.list()

for service_account in service_accounts:
    print(f"{service_account.id}: {service_account.name}")
```

For the automated route, unset `ANTHROPIC_API_KEY` and `ANTHROPIC_AUTH_TOKEN`, since both take precedence over federation. A workload that uses curl works differently: it exchanges its identity token itself, holds the minted token in `ANTHROPIC_AUTH_TOKEN`, and sends it as a bearer token.